**I'm new to the private-equity plugin in Anthropic's anthropics/financial-services repository. When I ask for a unit economics review of a target, what order does the work go in?**

The plugin's unit-economics skill lays out five steps. Step 1 identifies the business model, so the analysis fits the way the target earns revenue. Step 2 computes the core metrics: ARR (annual recurring revenue) and revenue quality, customer economics, retention and expansion, cohort analysis and the margin waterfall. Step 3 compares the unit economics to benchmarks such as the SaaS Rule of 40. Step 4 synthesizes the findings into a revenue quality score. Step 5 produces the output, which is an Excel workbook, a summary slide, and red flags with areas for further diligence.